**When I rotate our MCP tunnel token, do I also have to revoke the API token the setup container used? And can I reuse the identity token from install day?**

No on both counts. With programmatic access, the setup component for Claude Platform MCP tunnels (research preview) authenticates through Workload Identity Federation, so no API token exists to revoke. Federation tokens are short-lived, 1 hour by default, and expire by themselves. The OIDC JWT in `ANTHROPIC_IDENTITY_TOKEN` will have expired since you installed, so mint a new one for your environment before rotating. In a Docker Compose deployment, once `--token-version` is incremented and the federation rule and organization IDs are exported:

```bash
export ANTHROPIC_IDENTITY_TOKEN=...
docker compose run --rm setup
```